**Product Tracking Skills: an overview**

Product Tracking Skills is a plugin in the Claude plugin marketplace. It supplies an AI-powered workflow for product analytics instrumentation, which is the work of adding code to a product so that its use can be measured. The plugin is aimed at SaaS products, and its stated purpose is to make them data-ready. It does this in three broad moves: it scans the codebase, it builds a tracking plan, and it generates code.

Installing the plugin adds two kinds of component. The first is a set of seven skills, each invoked as a slash command. The second is a single background agent, the tracking watchdog. Between them, the marketplace listing says, they take a team "from zero to fully instrumented."

The code that the plugin writes is SDK wrapper code. The listing describes this output as production-ready and gives its coverage as 25+ analytics platforms. Four of those platforms are named: Segment, Amplitude, Mixpanel and PostHog. The figure and the description of the code's quality are the listing's own claims.

Everything that the plugin produces goes into one place, a directory called `.telemetry/`. All artifacts are stored there so that they can be kept under version control alongside the product's code.